`verifyWebhook(req)` checks the signature of a Zoom webhook in the meeting dashboard example of the Zoom plugin for Claude (`anthropics/knowledge-work-plugins`). It builds the string `v0:{timestamp}:{body}` from the `x-zm-request-timestamp` header and `JSON.stringify(req.body)`, computes its HMAC-SHA256 hex digest with `ZOOM_WEBHOOK_SECRET`, and prefixes `v0=`. The result must equal the `x-zm-signature` header; otherwise the handler answers HTTP 401 with "Invalid signature".

```javascript
function verifyWebhook(req) {
  const signature = req.headers['x-zm-signature'];
  const timestamp = req.headers['x-zm-request-timestamp'];
  const payload = `v0:${timestamp}:${JSON.stringify(req.body)}`;
  const expected = `v0=${crypto
    .createHmac('sha256', process.env.ZOOM_WEBHOOK_SECRET)
    .update(payload)
    .digest('hex')}`;
  
  return signature === expected;
}
```